**The connector-downloads folder in Claude Code**

The `connector-downloads` folder, located under `~/.claude/projects`, is where Claude Code on your computer puts a file saved from a connected app through file transfers with connectors (beta). Claude Code shows the path after saving. To use the file in your project, ask Claude to copy it there. By default, Claude Code deletes saved files after 30 days, so copy anything you want to keep. In plan mode, nothing is saved.